Daisuke maintains tooling for a game studio. After his script switches a disabled key back on, it makes a note in a log, but he has been writing "done" without looking at what came back. He would rather record what the server confirmed.

The Claude API's Enable API Key endpoint, `POST /v1/organizations/api_keys/{api_key_id}/enable`, answers a successful call with HTTP 200 and an `APIKey` object describing the key. In the example response, `"type"` is `"api_key"` and `"status"` is `"active"`. The example also carries `id`, `created_at`, `created_by`, `expires_at`, `key_type`, `name`, `partial_key_hint`, `principal` and `scope`.

Daisuke can log `id`, `name` and `status` from that object, so each entry shows which key was turned on and that it is now active. Archived and expired keys can't be re-enabled, and disabled Admin API keys can be re-enabled only in the Console.